**Prompt Review: Asking Claude for an Impact Report**

A tutoring nonprofit's draft request to Claude reads:

> Write our annual impact report.

**Comment 1: The writer and readers are missing.** An effective prompt gives your role and organization and names the audience, such as the board, major donors and foundation funders.

**Comment 2: No data is attached or described.** Program metrics are required context, uploaded as spreadsheets (such as XLSX), databases or documents. They typically include enrollment and demographics, attendance or engagement, pre/post assessment scores, volunteer or staff hours, satisfaction surveys, qualitative feedback from participants or families, and finances (revenue sources, expenses, cost per participant). This data feeds the report's Outcomes & Impact section, where Claude identifies the strongest metrics and presents them in tables and charts showing before/after comparisons, year-over-year growth and achievement against goals.

**Comment 3: Sections, design and tone are unspecified.** List what you need and the quality you expect.

A revised version addresses all three comments:

> I'm the Program Director at Bright Futures Learning Center, a nonprofit providing after-school tutoring for middle school students. Our annual impact report will go to our board, major donors, and foundation funders. I'm uploading enrollment and demographics, attendance records, pre/post test scores, volunteer hours, and our financial summary. I need an executive summary, data visualizations, narrative sections, demographics, a financial overview, and next year's goals. Use sophisticated design that matches professional nonprofit reports. The tone should be confident about our achievements while staying authentic and mission-focused.